**`max_retries=2`: what the default covers (Anthropic Python SDK)**

`max_retries` has a default of 2 in the Anthropic Python SDK, which allows up to three attempts for one request. The failures it applies to are connection errors, timeouts, 408 Request Timeout, 409 Conflict, 429 Too Many Requests and 5xx server errors. A value of zero disables retries:

```python
from anthropic import Anthropic

client = Anthropic(max_retries=0)
```

One exception affects the status list. When a response includes an `x-should-retry` header, the SDK follows that header in place of the status.